Ravi, a platform engineer, wrote one helper that adds the same product breakdown to every organization analytics call. It works for connectors, but the request for chat projects gets rejected each time.

The helper has to make an exception. The organization analytics `/apps/chat/projects` endpoint does not support the product dimension at all. A `product` entry is rejected there in either place it could appear: in `group_by[]`, which breaks results out by a dimension, or in `filter[]`, which scopes results using `dimension:value` pairs. Swapping `group_by[]=product` for `filter[]=product:chat` fails as well.

Get Connector Usage (`GET /v1/organizations/analytics/connectors`, for Claude Enterprise organizations with a `read:analytics` API key) behaves differently and accepts `product` for both grouping and filtering. Ravi's fix is to keep the product parameter on the connectors call and strip it from both arrays before calling `/apps/chat/projects`.